**Can a published saving go straight into a forecast?**

Not without testing. A developer may see that prompt caching took Claude Sonnet 5.5 from $5.13 USD to $1.05 USD per task on DeepResearch Bench II and expect the same ratio, but caching savings vary with how many turns a task takes. Run the lever on your own Claude Platform workload and record what it does there. The figures Anthropic reports for optimizing cost and intelligence come from internal measurements, and they are directional rather than promised.